**`/bug` and `/list-agents` in Claude Code 2.1.328**

`/bug`, the Claude Code command that sends a report, was changed in version 2.1.328 to ask Yes or No before sending. As a result, repeated Enters no longer send a report or open GitHub. `/list-agents` changed in the same release: it shows its list to the user alone, and Claude lists sessions itself when needed.